Two detectors in the anthropics/healthcare fraud-detection skill draw on Medicaid pharmacy and utilization data. D16 takes an annual data.medicaid.gov dataset broken out per state × NDC × quarter, called State Drug Utilization Data. D23 needs drug acquisition costs, which arrive every week in a date-stamped CSV at `download.medicaid.gov/data/nadac-…-<MM-DD-YYYY>.csv`. That weekly acquisition cost file is NADAC.